Farah designs admin screens and needs realistic columns for a table of vaults fetched from the Claude API. So far her mock-up uses guessed labels such as "title" and "date".

The example response of the beta List Vaults endpoint, `GET /v1/vaults`, shows the real field names of a vault object:

```json
{
  "id": "vlt_011CZkZDLs7fYzm1hXNPeRjv",
  "archived_at": null,
  "created_at": "2026-03-15T10:00:00Z",
  "display_name": "Example vault",
  "metadata": {
    "environment": "production"
  },
  "type": "vault",
  "updated_at": "2026-03-15T10:00:00Z"
}
```

The `id` begins with `vlt_`, and `type` is `"vault"`. Her "title" column maps to `display_name`, while "date" splits into the timestamps `created_at` and `updated_at`. The `metadata` object holds entries such as `"environment": "production"`. Because `archived_at` is null in this example, Farah's table has to handle an empty value there.